Under the heading Continuous Improvement, the comps-analysis skill in Anthropic's financial-services repository poses five questions to ask after a comparable company analysis is completed. They are: "Did the statistics reveal unexpected insights?", "Were there any data gaps that limited analysis?", "Did stakeholders ask for metrics you didn't include?", "How long did it take vs. how long should it take?" and "What would make this more useful next time?"